Oskar typed `devbox` into the list of permitted servers, the short name that everyone uses with `ssh`, and his developers still cannot connect from Code, the coding surface of Claude Desktop on 3P (third-party).

The short name is an alias. The managed key `sshHostAllowlist` wants the `HostName` from `~/.ssh/config`, not the alias, and jump hosts have to be added too. An entry is either a hostname or a wildcard:

```json
{
  "sshHostAllowlist": ["*.corp.example.com", "jump.example.com"]
}
```

The wildcard `*.corp.example.com` also matches `corp.example.com` itself, so that name needs no separate entry. Here it covers a `devbox` whose `HostName` ends in `.corp.example.com`, and the second entry covers the jump host.

When Oskar later retires a server, he should warn its users first. Removing a host from the list ends its sessions and terminals within minutes.